**I'm looking at a deployment's schedule through the Anthropic Terraform provider and see "0 9 * * 1-5". Cron isn't my thing. How do I read it, and what number is Sunday?**

That string means weekdays at 9am. In the `anthropic_beta_deployment` data source, `schedule.cron.expression` is a 5-field POSIX cron expression, and the fields run in this order: minute, hour, day-of-month, month, day-of-week. In "0 9 * * 1-5" the minute is 0, the hour is 9 and the day-of-week range is 1-5. Day-of-week takes values 0-7, and Sunday has two numbers: 0 and 7 both mean Sunday.